A newsletter editor generates alt text for pictures, and its developer is filling a settings dropdown that should offer only 5-generation Claude models able to take image input. Claude vision is a stable feature, and these models from that generation support it:

- Fable: `claude-fable-5-2`, `claude-fable-5-1`, `claude-fable-5`
- Mythos: `claude-mythos-5-2`, `claude-mythos-5-1`, `claude-mythos-5`
- Opus: `claude-opus-5-6`, `claude-opus-5-5`, `claude-opus-5`
- Sonnet: `claude-sonnet-5-6`, `claude-sonnet-5-5`, `claude-sonnet-5`
- Haiku: `claude-haiku-5-5`

`claude-mythos-preview` is supported too and can join the list. Whichever entry a user picks becomes the `model` value in the Messages API request, and the picture itself is sent as an `image` content block in the user message.